**Sandboxed Claude Science code can't reach a website**

When code running in the Claude Science sandbox on your connected machine fails to reach a website, name the site to Claude and ask it to allow access. Requests should go site by site, and only for permitted ones, where an admin restricts sites on the machine or Claude Science goes through your organization's proxy. Don't count on a confirmation prompt every time. Claude can skip it if you selected **Always allow** for a previous site, or if you're in **Auto** mode.